The Agent Proxy handles the Atlassian credential for the Claude Tag Jira & Confluence connector. It injects the credential at the network boundary, which is outside the sandbox. The credential in question is the Atlassian API token that an admin enters in the connect form together with the dedicated account's email address and the site's hostname, such as `your-domain.atlassian.net`.